**Q: I came across something called Quarkus Agent in the Claude plugin marketplace. Is that a separate AI agent that writes Quarkus code by itself, and who is behind it?**

It is not described as a standalone agent. The Claude plugin marketplace lists Quarkus Agent as a plugin made by Quarkus, and the listing describes it as an MCP server, meaning a server that supplies tools to an AI agent. Its intended users are AI coding agents, which use it to create, manage, and interact with Quarkus applications. So the coding agent is the party doing the work, and Quarkus Agent is what that agent connects to when it needs to start a new Quarkus application, manage one, or interact with one.